**Undoing a block deletion in Notion**

A block deleted through the Notion API can be brought back, because deletion there archives it (a soft delete). Restoring it takes `PATCH {"archived": false}`. One change that an update cannot make is switching a block's `type`; it edits content through the body `{<type>: {...}, archived?}`. In the notion-api skill's reference, part of the notion plugin in anthropics/claude-tag-plugins, the archiving call is `DELETE /blocks/{id}` and the updating call is `PATCH /blocks/{id}`.